Attaching External Storage to a setting can be refused by the Claude API. In these beta endpoints, External Storage means a bucket that an organization registered from its own cloud account. Two parts of the HTTP 400 response explain the refusal: `field` names the setting that the storage can't be attached to, which is the request field at fault, and `message` gives the reason. The error code is `storage_not_attachable`:

```
details: BetaStorageNotAttachableErrorDetails
  error_code: "storage_not_attachable"
  field: string
```